A developer at a small investing newsletter has a function that looks up share prices. So far he has described it in a paragraph of the system prompt and hoped for a parseable reply. The Claude API has a dedicated place for it: the `tools` parameter, which the beta `POST /v1/messages/count_tokens` endpoint also accepts and counts. His function is a client tool, one that his own code runs, and its definition looks like this:

```json
{
  "name": "get_stock_price",
  "description": "Get the current stock price for a given ticker symbol.",
  "input_schema": {
    "type": "object",
    "properties": {
      "ticker": {
        "type": "string",
        "description": "The stock ticker symbol, e.g. AAPL for Apple Inc."
      }
    },
    "required": ["ticker"]
  }
}
```

The `name` identifies the tool and the `description` says what it does. The `input_schema` is a JSON schema declaring one string property, `ticker`, which is listed as required. The object is one element of the `tools` array.